A screen reader user who connects to a remote machine over SSH and runs Claude Code there configures screen reader mode on that remote machine, where Claude Code is running. Either method works on that side of the connection: setting the `CLAUDE_AX_SCREEN_READER` environment variable to `1`, or adding `"axScreenReader": true` to the user settings file.